Tenants message a property management assistant that opens repair tickets through the developer's `create_ticket` tool. The team plans to adopt message threads for these conversations too. After long replies began spanning several requests, one leaking-tap ticket was never created.

The assistant uses Resumable Messages, a beta (header `resumption-2026-10-08`) that lets a paused turn be resumed. Tools and message threads each have their own rules when combined with it, so the team reviews the two separately.

For tools, the likely gap is reading only the final response. When a response has no `available` token and `stop_reason` is `tool_use`, the app adds that response's `content` to the turn's `assistant` message and then follows the client tool rules, because earlier responses can have tool calls too. An `incomplete_tool_use` item in `incomplete_content` is informational and never goes back in `messages`. The message thread rules get checked before that migration.